# `retained_by_another_directory` on `scim_user_deleted` (Claude Compliance API)

`retained_by_another_directory` is an optional, nullable boolean on the `scim_user_deleted` activity, which `GET /v1/compliance/activities` returns when a user is deleted through SCIM directory provisioning. A value of `true` means that the deletion removed none of the user's organization memberships, because another SCIM directory still lists the user.

The field is `null` or absent in three cases:

- the deletion removed a membership;
- the user had no membership to remove;
- the outcome was not determined.